# Worked example: recovering from `IMPORTER_EXIT` in Claude Desktop on 3P

Dana and Omar use Claude Desktop on third-party (3P) and are bringing their claude.ai history in with the import wizard. Both see **Import failed** with the code `IMPORTER_EXIT`. The wizard shows a code like this when it has no specific message for the cause, and it may pair the code with **Your claude.ai export didn’t import** or **Couldn’t import this export** instead. The export can still be valid. For a user who can import only by signing in, the message asks for a new sign-in and fetch.

**Dana signed in to fetch her export.** The wizard still shows **Import**, so she clicks it again and leaves the wizard open. Closing it would delete the fetched export, and there is a limit on how often an export can be fetched. Had **Import** been gone, she would have started again from **Settings > Import & export**.

**Omar used Choose file… on Windows.** He had renamed the `.zip` file and stored it deep in nested folders. He returns to the file as downloaded, neither renamed nor compressed again, and moves it to Downloads so that its full path stays under 260 characters. He reruns the import from **Settings > Import & export**.

**Dana's retry fails too.** Before she quits Claude Desktop, she opens **Help > Troubleshooting > Generate Diagnostic Report** and clicks **Export to file**. She reviews what the report contains, then sends her administrator the report's `.zip` file and the code. The administrator can pass both to the organization's Anthropic representative.